# Sessions and Scheduled Deployments in Claude Managed Agents: How They Differ

A session is one running agent instance in an environment. A scheduled deployment, a feature launched around June 2026, kicks off sessions autonomously on a recurring cron schedule without an external scheduler. The two share much of their configuration, with a few differences.

| | Session | Deployment |
|---|---|---|
| ID prefix | `sesn_` | `depl_` |
| `system.message` in `initial_events` | Not accepted | Accepted |
| What `budget` caps | That session | Each run separately |
| Clear `budget` with `null` and set it again | No | Yes |

**Creation.** `POST /v1/deployments` takes `name`, `agent` (id or pinned), `environment_id`, `initial_events` and `schedule:{type:"cron", expression, timezone}`. At least one `user.message` or `user.define_outcome` must be among the `initial_events`. An organization may have 1,000 deployments and can contact support for more.

**Attachments.** Files, GitHub, memory stores and vaults are optional and use the same configuration surface as a session.

**Spending.** The deployment `budget` has the same shape as a session budget, with the amount in cents, so "500" is $5. It does not limit the deployment's cumulative spend.

**The link between them.** Each firing is tracked as a deployment run (`drun_…`) carrying `trigger_context:{type:"schedule"|"manual", scheduled_at}`. Success produces a `session_id`. Failure produces an `error.type` such as `agent_archived_error`, `environment_archived_error` or `session_rate_limited_error`. A rate-limited trigger is recorded without a retry and tried again at the next occurrence. Runs are listed with `GET /v1/deployment_runs?deployment_id=…`, optionally filtered by `has_error=true`.